**Q: My home partition is tiny. Can Claude Code save its session history somewhere other than `~/.claude`?**

Yes. Set the `CLAUDE_CONFIG_DIR` environment variable to the directory you want, and Claude Code uses it for storage in place of `~/.claude`. That includes session transcripts, the JSONL files that record each conversation and let you resume it later.

```bash
CLAUDE_CONFIG_DIR=/data/claude claude
```

Without the variable, transcripts go to `~/.claude/projects/<project>/<session-id>.jsonl`, where `<project>` is derived from your working directory path. `CLAUDE_CONFIG_DIR` governs the location only. How long Claude Code retains transcripts is a separate control, the `cleanupPeriodDays` setting in `settings.json`.